**Which source ranks highest for Claude Desktop on a Mac**

On a Mac, settings authored locally for Claude Desktop sit in `~/Library/Application Support/Claude-3p/configLibrary/` and rank lowest. Above them comes a profile installed for one account, stored at `/Library/Managed Preferences/<user>/com.anthropic.claudefordesktop.plist` and called the user profile. An administrator who wants the top rank deploys to `/Library/Managed Preferences/com.anthropic.claudefordesktop.plist`, which covers the whole computer and is called the machine profile.